**Measuring first or improving first?**

*I'm planning next month's work on a Claude-powered summarizer, with one ticket for "build eval" and one for "hill-climb". Can two people do them in parallel?*

Schedule them in sequence. Eval-building comes first, and it gives you a way to measure the app. Eval hill-climbing (`/claude-api hillclimb`) picks up where that stage leaves off: it uses the measurement to move a number, such as pushing the quality score up, or pushing cost or latency down while quality holds. Every hill-climbing round begins by running the eval, so the second ticket depends on what the first one delivers.